**For the visualization lesson, do I have to bring my own data? And if I use the planet file, can I publish from it?**

You don't need your own data. The visualization lesson (lesson 33) in AI Fluency for Scientists, a beta course on Claude Academy, offers three open datasets to choose from. One is a spreadsheet file of every confirmed planet outside our solar system, covering size, mass, orbit and distance. It comes from the NASA Exoplanet Archive, which Caltech operates, and you should credit the archive if you publish from the data. If the download opens as text in your browser, save the page as a file before attaching it in Claude.